`egress.mode: fqdnGke`, the hostname-based egress mode (GKE only, needs Dataplane V2) of the `cma-sandboxes` Helm chart, filters where a Claude Managed Agents sandbox connects. It does not filter what is sent or which names are looked up, so code can still carry data out in DNS lookups to whoever runs a chosen domain's name server. It excludes no internal ranges and trusts each listed name's DNS; list only hosts whose DNS you trust. A connection to an IP the sandbox never resolved, or to an address a permitted name resolved to earlier, is not matched.